An organization policy that makes Anthropic Human Review mandatory conflicts with Enterprise Frontier Safeguards (beta), because the feature needs that review turned off. Ask an admin to change the policy if you plan to save a workspace with your own Amazon S3 bucket. While such a policy is in force, you may spot a sign of it in the Claude Console: the **Enterprise Frontier Safeguards** card might be marked **Ineligible**.